A site-builder company runs Claude Code in a container for each customer. The developer has placed the settings and credential files in a folder there, and now needs to tell the client which folder and which settings to use.

Two environment variables do this. The setup belongs to Linked billing, the beta Claude Platform OAuth feature in which a customer's OAuth access token bills only that customer. The files form a configuration profile: `configs/customer.json` with authentication type `user_oauth`, and `credentials/customer.json` holding the token. `ANTHROPIC_CONFIG_DIR` takes the configuration directory that contains both folders, and `ANTHROPIC_PROFILE` takes `customer`:

```bash
export ANTHROPIC_CONFIG_DIR=/sandbox/anthropic-config
export ANTHROPIC_PROFILE=customer
```

The directory path shown is an example. The Anthropic SDK and the Claude Agent SDK can read such a profile too. Other credentials in the container must be unset, because each can take precedence over the profile.